`status_code` and `response` are the two attributes of `APIStatusError` that carry detail about a failure in the Anthropic Python SDK. This exception means that the Claude API returned an error response. `status_code` contains that response's status, while `response` is the raw `httpx2.Response` object, headers included. The class is one of the subclasses of `anthropic.APIError`.

```python
import anthropic

client = anthropic.Anthropic()

try:
    client.messages.create(
        max_tokens=1024,
        messages=[{"role": "user", "content": "Hello, Claude"}],
        model="claude-opus-5-6",
    )
except anthropic.APIStatusError as error:
    print(error.status_code)
    print(error.response)
```